A consultant has several agents set up in her workspace and spends her day in Claude Desktop. She wants to hand work to those agents from the app she already has open.

The Managed Agents: MCP Server (TypeScript) quickstart in Anthropic's claude-quickstarts repository makes that possible. It is an MCP server, here a program that offers tools for a Claude client to call, and it exposes the Claude Managed Agents Sessions API as nine tools. It works over either of two transports, stdio or Streamable HTTP.

With the server in place, Claude Desktop, Claude Code or claude.ai can drive the agents already in your workspace. The client can list the agents, start a session, send a message and wait for the reply.